**Delete and archive for an environment: two names for one action?**

They are separate operations in Claude Managed Agents (beta), with different methods, paths and results.

```
DELETE /v1/environments/{environment_id}
POST   /v1/environments/{environment_id}/archive
```

The first, DeleteEnvironment, deletes the environment and answers with HTTP status 204. The second, ArchiveEnvironment, turns the environment read-only: existing sessions carry on, while new sessions can no longer reference it. Archiving is not a temporary pause, because the archived state is terminal and nothing unarchives it.

In the Python and TypeScript SDKs the two calls are `client.beta.environments.delete` and `client.beta.environments.archive`. In Go they are `client.Beta.Environments.Delete` and `client.Beta.Environments.Archive`. Over plain HTTP, both require `anthropic-beta: managed-agents-2026-04-01`.